"The branch closes soon, so be brief" should shape just one answer from a public library's catalog helper. Its first request fails with `messages.3.clear_at: Extra inputs are not permitted`.

That error means `clear_at` was sent without its beta header. Turn-scoped system messages, which reach the model for one turn, are in beta and need `mid-conversation-system-clear-at-2026-08-21` in the `anthropic-beta` header. The Python SDK takes it through `betas`:

```python
client = anthropic.Anthropic()

response = client.beta.messages.create(
    model="claude-opus-5-6",
    max_tokens=4096,
    messages=[
        {"role": "user", "content": "Any novels about lighthouses?"},
        {
            "role": "system",
            "clear_at": "next_user_message",
            "content": "The branch closes soon, so be brief.",
        },
    ],
    betas=["mid-conversation-system-clear-at-2026-08-21"],
)
```

One platform differs. With the InvokeModel API on Amazon Bedrock (`bedrock-runtime`), the value belongs in the `anthropic_beta` array of the request body instead of a header.